Order matters when deleting one workspace's Claude Tag data on Slack Enterprise Grid. Suppose the Grid is connected to Claude and the workspace has its own install of the Claude app while also being covered org-wide. A Slack Org Owner or Org Admin first takes the workspace out of the org-wide coverage, and the workspace uninstall comes second. Skipping the first step means Claude continues to work there and deletion might not happen. An admin who wants the data kept should not uninstall the workspace's copy. The cause of this exception is the org-wide installation.